When TypeScript code can no longer find `AnthropicBedrock.Completion`, `AnthropicBedrock.APIError` or `AnthropicBedrock.HUMAN_PROMPT`, or when a subpath import like `@anthropic-ai/bedrock-sdk/resources/completions` fails, the remedy is to import from the main Anthropic SDK, `@anthropic-ai/sdk`:

```ts
import Anthropic from '@anthropic-ai/sdk';

type Completion = Anthropic.Completion;
```

These breaks date from 2024-01-31, when Anthropic's Bedrock SDK was rebuilt on top of the main package. Every subpath import was affected, and the default import stopped exporting types. The release was `@anthropic-ai/bedrock-sdk` version 0.7.0.